**Questions Developers Ask About the 0.x, 1.x and 2.x Lines of the `anthropic` Python SDK**

*Which line am I on right now?*
There are two places to look, and both are worth reading. The installed version comes from the environment itself:

```bash
python -c "import anthropic; print(anthropic.__version__)"
```

The declared requirement is the `anthropic` entry in the project's manifest or lockfile: `pyproject.toml`, `requirements*.txt`, `setup.py` or `setup.cfg`, `Pipfile`, `uv.lock`, or `poetry.lock`. A project that turns out to be on 1.x already needs no dependency bump for a 0.x to 1.x upgrade, only a cleanup of its call sites.

*Which API version does each line send?*
The API version is a date-shaped identifier that the SDK sends to the Claude API. With 1.x installed it is `2023-06-01`. With 2.x it is `2026-10-21`. Moving to 2.x therefore changes the API version and is a separate migration from the move to 1.x.

*Does 1.x still use `httpx` for HTTP?*
No. Its HTTP layer is built on `httpx2`, a maintained fork of `httpx`. Review any module that hands `httpx` objects to the SDK. Also review HTTP mocks and tracing instrumentation that patch `httpx`, because they silently stop seeing SDK traffic.

*My 0.x code used deprecated features and still ran. Will it run on 1.x?*
Do not count on it. Long-deprecated surface that survived through 0.x was taken out in 1.x, so code that depends on a removed piece has to be edited.